The listener of the Claude Code self-hosted Agent Proxy (public beta) is the port on which the proxy takes connections from runners. You choose the port, and the examples use 8443. Open it only to your runners' network or to a TLS terminator placed in front of the proxy. On a VM, permit SSH only from the network you connect from. Apart from the optional health listener on port 8081, block all other inbound traffic over both IPv4 and IPv6.